**Async work has to be stored somewhere**

Requests handled asynchronously on the Claude API need storage, and the retention period for that storage is 29 days. Neither zero data retention (ZDR) nor HIPAA readiness covers it, so an organization with HIPAA readiness enabled shouldn't send protected health information this way. Some organizations can't submit new work at all: those refusals occur under Enterprise Frontier Safeguards ZDR (beta) or with Anthropic Human Review off. The feature is batch processing, served at `/v1/messages/batches`.